A screenwriter subscribes to Claude Ultra and now wants a small program that checks character names and timelines across script drafts by calling the Claude API. Her new API account has no free credits, and she is about to pull out a credit card.

She has another option first. Claude Max, Claude Ultra, and Claude Team plans include API credits each month, and someone who has one of those plans can claim them. Claiming is an alternative to buying credits as a way to get started with the Claude API, so her continuity checker can begin on what the Ultra plan already includes. Buying remains available on the Billing page of the Claude Console at `platform.claude.com/spending/billing`, with a $5 USD minimum. The API itself has no free tier or self-serve trial.